Three and ten are the daily caps Zoom places on calls that concern a single meeting or webinar registrant. Adding that registrant is allowed 3 times a day, while updating that registrant's status is allowed 10 times a day, and each count starts over at 00:00 UTC. The Zoom Plugin for Claude records the two caps as Registrant Addition and Registrant Status Updates in its REST API rate-limits reference.